**`disabledBuiltinTools` in an MDM profile or bootstrap server response**

`disabledBuiltinTools` removes tools in Claude Desktop on third-party (3P), and it can block nested sessions, the separate sessions that Claude starts for a task in Code. For devices that an MDM profile configures, add the two names below to the key in that profile. For devices that a bootstrap server configures, add them to the key in the server's response.

```text
mcp__ccd_session__start_session
mcp__ccd_session__hand_off_to_session
```